**Q: I'm wiring the Claude API into a PHP project and want to log each type of failure separately. Which classes does the SDK throw?**

The PHP SDK keeps its exceptions in `Anthropic\Core\Exceptions\*`, with a class for each of these cases:

| Failure | PHP class |
|---|---|
| 400 | `BadRequestException` |
| 401 | `AuthenticationException` |
| 403 | `PermissionDeniedException` |
| 404 | `NotFoundException` |
| 422 | `UnprocessableEntityException` |
| 429 | `RateLimitException` |
| >=500 | `InternalServerException` |
| Network failure | `APIConnectionException` |

The base classes are `APIStatusException` and `APIException`. For per-type logging, give each class you care about its own `catch` clause and place a base class after them. The full name of the 429 class, for instance, is `Anthropic\Core\Exceptions\RateLimitException`.